You can't give the same Claude model a second try by listing it again under an alias. After aliases resolve, each backup named on a Claude API request must differ from the other backups and from the requested model, and it must be a permitted fallback model for the requested one. Backups get a single attempt apiece, first to last. Fewer than one or more than three returns a 400 error. These limits govern a `fallbacks` list in the server-side fallback beta.